An associate on a wealth management team is preparing notes for an adviser ahead of reporting season. In a hurry, he starts the pre-earnings command from Anthropic's equity-research plugin without typing which stock he means, then wonders whether Claude will guess or simply fail.

The `earnings-preview` command in the `anthropics/financial-services` repository addresses this directly. Its instruction to Claude is:

```
If a ticker is provided, use it. Otherwise ask the user which company is reporting.
```

So the command handles two cases. When a ticker follows the command, Claude is told to build the preview for that company. When none is given, as here, Claude is told to ask which company is reporting. The associate can answer that question, or include the ticker up front next time, as the argument hint `[company ticker]` suggests.